**Q: I figured the worst an AI-written security patch could do is fail to close the hole. So stricter is always better, right?**

Not in the experience of one team quoted in Anthropic's guide "Using LLMs to secure source code" (May 27, 2026). Its most common patch failure was excessive restriction. In the team's words: "The recommended patches tend to be as restrictive as possible, to the point that they would break connections with other services. It would address the issue, but break the dependencies that allow the service to work in the first place." Those patches did resolve the vulnerability, yet they damaged the service. The guide's regression check, in which the original test suite must still pass, is the step meant to catch over-restrictive patches.